The `input(Class<T>)` method of `BetaToolUseBlock`, the beta type for one tool call in the Anthropic Java SDK, parses the call's JSON parameters into an instance of the class that defines the tool. The dispatcher below first compares the tool's name, then parses, then runs the class's own `execute()` method, with a fallback when the parsed value is `null`.

```java
static class Weather {
    public String temperature;
    public Weather(String temperature) { this.temperature = temperature; }
}

static class GetWeather {
    public String location;
    public Weather execute() { return new Weather("27C"); }
}

private static Object callTool(BetaToolUseBlock toolUseBlock) {
    if (!"get_weather".equals(toolUseBlock.name())) {
        throw new IllegalArgumentException("Unknown tool: " + toolUseBlock.name());
    }
    GetWeather tool = toolUseBlock.input(GetWeather.class);
    return tool != null ? tool.execute() : new Weather("unknown");
}
```